**Incident review (illustrative): a fresh PHP build breaks calls to Claude Opus 4.6 on Bedrock**

*Scenario.* A PHP storefront calls Claude Opus 4.6 on Amazon Bedrock's `bedrock-runtime` endpoint through the Anthropic PHP SDK. Its build installs `anthropic-ai/sdk` with no upper bound. After a clean rebuild, requests begin to fail with status 400, although no application code changed.

*Cause.* The rebuild pulled in the latest SDK. That release sends API version `2026-10-21` by default, and the default applies to traffic through Amazon Bedrock as well. On Bedrock, Claude models numbered 4.6 or lower don't support that API version, and a request carrying it can come back as a 400 error.

*Repair.* The team reinstalls with a constraint that holds the SDK to the last major version before `2026-10-21`, alongside the AWS SDK for PHP:

```bash
composer require "anthropic-ai/sdk:<1.0" aws/aws-sdk-php
```

*Prevention.* Any service that calls models numbered 4.6 or lower through an Anthropic SDK stays on the version it already uses, and that version is pinned at the place of installation, so the next install can't upgrade it.

*Related check.* A Ruby worker in the same company calls the same model. Its Gemfile already has the constraint, so it was unaffected:

```ruby
# Gemfile
gem "anthropic", "~> 1.0"
gem "aws-sdk-bedrockruntime"
```

The limits look different because the two SDKs number their releases differently: PHP stays below `1.0`, while Ruby stays on `~> 1.0`. Should the Ruby worker adopt Anthropic's example that lists available models, it will also need `gem "aws-sdk-bedrock"`.